An exceeded rate limit, a bad search query parameter and an internal error each get a distinct label from the web search tool on the Claude Messages API. Rate limiting is reported as `too_many_requests`, the invalid parameter as `invalid_tool_input`, and the internal error as `unavailable`. Three further labels complete the set of six: `max_uses_exceeded`, `query_too_long` and `request_too_large`. A handler finds whichever one applies in `error_code`, on the single error object that fills the `content` of a `web_search_tool_result` block.